**Is "citations off everywhere" always a legal setup?**

*I've learned the Claude API wants matching citation settings across my `search_result` blocks. As long as they match, I'm safe in every request, right?*

Almost, with one exception. On the Messages API, `search_result` blocks (your own retrieved content, labeled with a source and title) can normally be uniformly cited or uniformly uncited, and only a mixture produces an error.

Enabling the web search tool in the same request removes the uncited option. In that case each `search_result` block must carry:

```json
"citations": { "enabled": true }
```

Leaving the field out does not satisfy this, since citations on search results are disabled by default. Without web search, all on and all off both work. With web search, all on is the only permitted configuration.